**Is there some way to get Claude Code to properly understand an Elixir project, the way my editor does?**

Yes. The Claude marketplace lists a plugin called Elixir LS, under the identifier `elixir-ls-lsp`. It integrates ElixirLS with Claude Code. ElixirLS is a language server, a background program that analyzes Elixir code and reports what it finds to the tool using it. Through that integration, the plugin provides code intelligence and diagnostics for Elixir projects. The marketplace listing sums it up as "ElixirLS for Claude Code — code intelligence and diagnostics for .ex, .exs, .heex files."